**Writing the runbook for Safety Notices. What types exist and what's the action for each?**

A Safety Notice in Enterprise Frontier Safeguards (beta) is a message from Anthropic about your Safety Cases (its requests to investigate a set of messages) or about your whole organization. Route on `kind.type`, which has three values:

- `response_requested` is a request to respond. Answer it by writing the response file for the Safety Case.
- `question` is a question from Anthropic. Answer it by contacting your Anthropic account team.
- `warning` is a warning, and its text is in the notice's `message` field.

In the notice, the type looks like this:

```json
"kind": { "type": "response_requested" }
```

A response file answers a Safety Case, so it isn't the way to reply to a question.